**Looking for an older model in Claude Code's picker**

Noor teaches an evening programming class and writes step-by-step handouts. One step has students choose a model in Claude Code, and a few need an older model to reproduce last term's exercise. She wants to describe where to find it, and whether opening the extra entries shifts the numbers her handout cites.

The `/model` command opens the picker. Claude Code 2.1.321 (November 9, 2026) improved its layout: "More models" became an unnumbered row placed below every other row. Older models open under that row, and the remaining rows keep their numbers.

```
/model
```

Noor's handout can tell students on 2.1.321 or later to go to the bottom row, "More models", and choose from the older models that appear beneath it. Opening it leaves the numbered choices above unchanged.